**Q: The Claude Console refuses to let me publish my Sign in with Claude app. What am I likely missing?**

Start with unsaved edits. The Console blocks publishing while any of the OAuth app's tabs holds unsaved changes, so go through them and save.

Next, check where you are. A review can be sent only from your organization's default workspace, so switch to it if you're in another one. When that default workspace is in the EU, the Console can't send the app for review at all, and you need to contact Anthropic support.

For a confidential client (an app with a back end), also confirm before publishing that client authentication is set up, with either a client secret or a signed JWT. Sign in with Claude is in beta.